Fixing one Claude Sonnet 5.6 incompatibility can set off another error if the timing is wrong. Say a developer strips `nullable` from a strict tool's schema and sends the revised tool in a conversation that already contains thinking blocks. The tools ahead of those blocks have now changed, which fails the Messages API check on returned thinking blocks. By default the result is a 400 error, "bound to a different conversation." Applying any tool-changing fix only in new conversations avoids it.